`thinking.type: "enabled"` is the Claude API setting that turns on extended thinking. It is accepted only on Claude 4.6 and earlier models and on Claude Mythos Preview. Models outside that group do not accept it. The value differs from `thinking.type: "adaptive"`, which selects adaptive thinking. Extended thinking also cannot be combined with `max_tokens: 0`, the request form used to pre-warm the prompt cache, and that pairing returns an `invalid_request_error`.